`designs.csv`, the merged table of candidate binders, is built from per-batch files named `scores/<batch>.csv`, in which every candidate has a separate row for each structure predictor. Producing them needs no GPU and usually finishes in minutes. Cluster users have three places to do it: the utility pod, a CPU-only job, or their local machine after bringing the confidence files back. The work is step 4, scoring, pose agreement and clustering, of binder-gauntlet in the anthropics/life-sciences repository.